**Gateways, proxies, and libraries: verify their output**

A gateway, proxy, or library sits between an application and Claude, and it may send something other than what it received. For models with preserved thinking, such as Claude Opus 5.6, this matters because the prefix check fails when `system`, `tools`, or earlier messages differ from what preceded a thinking block. Append-only habits, meaning the code never edits what it already sent, suffice only if nothing rewrites requests on the way. Developers in this position should compare the request the intermediary sends with the one they handed it.